**Plugin object reference: fields tied to the served version (Plugins API)**

Each plugin object returned by the Claude Enterprise Plugins API stands for a plugin that lives either in an organization marketplace or in a member's personal marketplace. Six of its fields are taken from the served version, meaning the version members currently receive: `display_name`, `description`, `manifest_version`, `content_scan`, `components`, and `reach`. Because of that, a single `GET /v1/organizations/plugins` call reports what members are being served. The Plugins API is limited to Claude Enterprise organizations. Claude Platform (Claude Console) organizations and organizations with HIPAA readiness enabled cannot use it.